The Message Batches API processes Claude Messages requests asynchronously, which means that responses are not returned immediately and are collected later. This design requires server-side storage of both inputs and outputs. The stored data is needed until the batch completes and its results are retrieved, and retention lasts for up to 29 days after batch creation.